Slide decks, dashboards and one-pagers were built with Claude inside Microsoft apps by the Programs, Sourcing and Operations teams, while forms and website edits were the daily work of marketing manager Jay Martin in Claude in Chrome. Each team learned from Martin how to set up a Claude project containing its own documents. Paid seats, about 14 in all, went only to staff who would make in-depth use of tools such as Claude Cowork. A Claude customer case study records this setup at Montgomery County Food Bank in Texas.